**Q: Our admin set one model's rate limit to 0 in our workspace, but that model is still in my fallback list. Will it just be passed over?**

No, it stops the process. Server-side fallback is the Claude API beta that retries a refused request on the models in `fallbacks`. When the turn reaches a fallback model that a workspace rate limit of 0 blocks, the API returns the previous model's refusal, and the entries listed after the blocked one don't run.

The refusal also won't point at the culprit: `stop_details.recommended_model` is `null` here. That differs from a fallback model that is rate limited or overloaded in the ordinary way, where the field names the model.